Kwame works at a consultancy with two lines of business. It runs a chat product for individual subscribers, and it also resells Claude access to other companies. He assumed the two kinds of customers would need different record types and began sketching two separate classes for parsing responses.

One type covers both. When Kwame calls Get User Profile, the beta Claude API endpoint at `GET /v1/user_profiles/{user_profile_id}`, the response is a `BetaUserProfile` object. That object is a record of an entity that the platform serves through the API. An end-user of the platform's product is one example of such an entity, and a company that the platform resells Claude access to is another.

So a subscriber to the chat product and a reseller client each come back as a `BetaUserProfile`, and Kwame can parse both with the same class.